# Questions and Answers on Section S2 of the Solo Path

Section S2, "Client expectations and economics", belongs to the solo-practitioner path of `/cold-start-interview`, the setup skill for the litigation-legal plugin in Anthropic's claude-for-legal repository.

**What does S2 stand in for?**
It takes the place of the in-house questions on risk calibration, reserve methodology and the settlement authority ladder. According to the skill, solos neither run reserves nor escalate to a general counsel, and the same decisions appear as client-facing economics.

**Which fee structures can a lawyer choose?**
There are four, and the lawyer picks the one fitting most of their work. Contingency is assumed by default for plaintiff-side personal injury, employment and consumer matters, with questions on the standard percentage, pre-suit versus post-suit rates, cost advances and the exposure at which contingency stops. Hourly/retainer covers the rate, standard retainer and trust-account mechanics. Flat fee covers matter types and the fee range, and mixed asks for a description.

**What is asked about client communication?**
Claude is to ask how often clients are updated, whether by phone call, email, letter or client portal, and what the default posture is in settlement conversations.

**Does the skill impose a test for taking a case?**
It records the lawyer's own framework without judging it. Its example for plaintiff work is "liability clear, damages > $50K, statute has a year or more, client credible". Defense-side solos describe their view of exposure.

**What if the lawyer has nobody to consult?**
A name, a role, or "nobody — I decide on my own" are all accepted answers.

**Why share a client update?**
The skill regards a written update as the solo equivalent of an in-house board memo. From a redacted one, Claude is told to extract structure and tone for the house-style section.